Training AI on real-world health records, and not on general text from the web, was an approach that Epic was pursuing in-house, according to remarks made at Anthropic's "The Briefing: Enterprise Agents." Seth Hain, the SVP of R&D at the company behind MyChart, brought up the work when Jonathan Dahlberg asked about the future of healthcare and AI. The name he gave to these systems was medical event models.